**Reading what the search handed back**

Noor, a data journalist, has run a similarity search over archived council reports. She now holds a Python variable called `results` and wants to print a short preview of each match with its score.

In the RAG (Retrieval-Augmented Generation) walkthrough of the Claude Academy course "Claude with Amazon Bedrock", the `search` method of the custom `VectorIndex` class returns (doc, distance) pairs. The `doc` carries the metadata stored with the embedding (the chunk's numerical vector), and the chunk text is read from `doc["content"]`. The `distance` is the cosine distance score, where lower means more similar.

```python
results = store.search(user_embedding, 2)

for doc, distance in results:
    print(distance, "\n", doc["content"][0:200], "\n")
```

The slice `[0:200]` limits each preview to the first 200 characters. The `"content"` key exists because each chunk was added with `store.add_vector(embedding, {"content": chunk})`.